On a Mac with a full disk, Claude Desktop commands can fail until the app restarts, and recently written workspace files can be damaged, so some free space should be kept. This warning accompanied a third-party (3P) change in v19.28495.1, dated 2026-12-15, that applied to macOS and Linux and allowed lower disk use. The saving began with the next update of the component concerned, the Claude tab's workspace.